An executor for the Claude API's browser use tool (`browser_toolset_20260801`) never needs to write prose about downloads. Claude reads a generated line beginning, for instance, `Download completed with download_id: dl-1`, on any kind of member result, even `zoom` or tab management. The order is your text, a blank line, one line per event in the sequence sent, then any Tab Context footer of open tabs. An image-only `screenshot` result receives the lines as a new text block with the footer after it. These lines come from the download entries in `browser_state`'s `state_changes`.